A user writes to Fatima that her Claude Code reporting plugin is disabled. The plugin depends on a charting plugin with the range `^2.0`, and the user somehow ended up with a release outside that range. Fatima had assumed the range would pick the right release.

The explanation lies in the dependency's plugin source. Claude Code resolves a version constraint through git tags, and that applies only to git-backed sources. The charting plugin is listed with an `npm` source. For a dependency with an `npm`, `archive`, or `command` source, users can receive a version outside the constraint.

Claude Code still checks the constraint when the plugin loads. If the installed version doesn't satisfy it, the dependent plugin is disabled, which is what Fatima's user saw.